Covering a support desk around the clock with people can be expensive and difficult, whereas Claude does not tire and can respond at any hour. When queries spike without warning, Claude can also handle the extra volume, so the business does not have to recruit and train more agents. Anthropic's customer support agent guide names these two signs that Claude fits: a 24/7 availability requirement and rapid scaling during peak periods.